**Permission policy (Claude Desktop on 3P)**

A permission policy is the part of the Enterprise Admin Console that sets the Claude Desktop on third-party (3P) settings that differ for one group of users. The console is the browser-based place on claude.ai where administrators edit the 3P configuration. After a user signs in with a work account, the app downloads the settings that apply to that user.